The cursor is sitting after the package name in a requirements file for a theater's subtitle-drafting tool. The developer means to type a 1-point-something version for the Claude client but has only heard about that release secondhand.

One command replaces hearsay with the list of published versions:

```bash
pip index versions anthropic
```

It confirms that a 1.x release of the `anthropic` Python SDK exists, so the requirement can be installed. The newest 1.x in the output is the one to use. A 2.x entry is a different target: it sends Claude API version `2026-10-21`, whereas 1.x sends `2023-06-01`.

If the output shows no 1.x at all, the upgrade stops there and the project owner is told, because the requirement would be uninstallable. With no network, `>=1,<2` serves as an unverified fallback.